`CLAUDE_CODE_PLUGIN_SEED_DIR`, set in a container's environment, tells Claude Code at runtime where its plugin seed is. A seed is a plugins directory populated at build time.

```bash
CLAUDE_CODE_PLUGIN_SEED_DIR=/opt/claude-seed
```

The variable accepts several paths, separated by `:` on Unix or `;` on Windows. For any given marketplace or plugin cache, Claude Code takes the first seed that contains it.